Not every Claude API key is scoped to one workspace. With a key that lacks this scope, a Python program states the workspace itself, and it does so at the moment it creates the client. The workspace ID travels as a header called `anthropic-workspace-id`, and the Anthropic Python SDK argument that holds this header is `default_headers`:

```python
import anthropic

client = anthropic.Anthropic(
    default_headers={"anthropic-workspace-id": "wrkspc_..."}
)
```

The real ID replaces `wrkspc_...`.